Halfway through a demo run, a product manager named Greta sees the automated checks fail on the agent's first fix. Later a review blocks the merge. She asks whether the example is broken.

Both setbacks match obstacles placed there on purpose. She is watching `CMA_orchestrate_issue_to_pr.py`, a Claude Managed Agents cookbook in the anthropics/claude-cookbooks repository. Its mock maintainer workflow, in `managed_agents/example_data/orchestrate`, plants two recovery points, meaning places where the agent can hit a failure and has to get past it.

The first comes from CI: an incomplete first fix to the buggy `slugify()` function fails CI with a pytest traceback. The second comes from review: the mock reviewer-bot blocks the merge if `slugify()` is missing a docstring. Each has a condition attached, so the CI failure depends on the fix being incomplete and the block depends on the docstring being absent.